**Making sure Claude searches the internet**

With web search on, Claude invokes a search tool when a topic benefits from current information. A person who wants to be certain that a search happens, rather than leaving it to the topic, can ask for one in the message itself. In the Claude apps, on models that support web search such as Sonnet 5.5 or Fable 5.1, the wording to include is "Use web search" or "Search the web". Team and Enterprise accounts also depend on an Owner or Primary Owner having turned the feature on for the workspace.